Two details deserve attention when swapping in custom tool results with the beta tool runner in Claude's PHP SDK. The assistant's turn must be supplied together with the results, because the runner skips its automatic append once messages are supplied by hand. And a turn in which Claude called no tool gets nothing supplied at all, which lets the `foreach` loop over the runner finish. Both are handled by guarding on a non-empty `$toolResults`, the list of hand-built `tool_result` arrays, and passing an assistant and a user message to `$runner->pushMessages()`.

```php
if ($toolResults !== []) {
    $assistantTurn = ['role' => 'assistant', 'content' => $message->content];
    $resultTurn = ['role' => 'user', 'content' => $toolResults];
    $runner->pushMessages($assistantTurn, $resultTurn);
}
```